Claude Enterprise limits the setup of customer-managed encryption keys (CMEK) to two roles, Owner and Primary Owner, and holding either one meets the role requirement. CMEK is the optional feature that has Anthropic encrypt certain data at rest with a key kept in the customer's AWS KMS, Google Cloud KMS, or Azure Key Vault. Other products name different roles; Claude Platform, for example, requires Organization Admin.